**Turning a general-purpose agent into a specialist**

Some procedural knowledge is beyond what any model can fully possess, and a general-purpose agent becomes a specialized one when it is handed that knowledge for a particular domain or task. The package that carries it works like an "onboarding guide": it is modular, self-contained, and holds specialized knowledge, workflows and tools that extend what Claude can do. Such a package is called a skill, according to the definition given by skill-creator, a guide in Anthropic's financial-services repository.